**I've shipped native mobile apps with the Zoom Video SDK before. I assume the Unity wrapper's version number tracks the Android and iOS SDK releases, so I can match them up?**

That assumption is mistaken, according to the Unity reference in the `video-sdk` skill of the partner-built Zoom plugin for Claude (anthropics/knowledge-work-plugins repository). It states that "Unity wrapper versioning is independent from native Android/iOS/macOS SDK streams." The Unity wrapper has its own release numbering, so its number should not be expected to line up with a native SDK's number. The reference's own figures show two separate sequences: the wrapper release it records is `0.0.2-beta`, while the native package family it names is 2.5.0.